The active tab is where Claude Messages API browser tools like `get_page_text`, `scroll_to` and `scroll` act unless the call says otherwise. Directing one of these actions at a particular tab means naming that tab in the input. The optional field that does so is `tab_id`; the `scroll_to` input below leaves it out and therefore applies to the active tab.

```json
{
  "target": { "type": "ref", "ref": "ref_7" }
}
```